Staying on a 4-series model does not rule out direct access to remote Model Context Protocol (MCP) tools from Claude's Messages API, provided the model is one of six. The two identifiers with a date suffix are `claude-haiku-4-5-20251001` and `claude-opus-4-5-20251101`. The four without one are `claude-sonnet-4-6`, `claude-opus-4-6`, `claude-opus-4-7` and `claude-opus-4-8`. All six are supported by the beta MCP connector.